Manual handoffs between AI and existing systems are an acceptable starting point for a pilot when they are necessary, with automated connections added later as the pilot proves its value. The reasoning is that connecting to legacy systems often turns out more complex than first estimated, and early learning should not wait for perfect integration. Anthropic gives this advice in its Enterprise AI Transformation Guide.